**Q: Brand-new Ubuntu box, and I'm new to apt repos. Where do I put the signing key for Claude Code? Also, curl says "command not found."**

Fresh Debian and Ubuntu installations may not include `curl`, which downloads the key, or `gpg`, which verifies it. If either one reports `command not found`, install both first:

```bash
sudo apt install curl gnupg
```

Next, create the keyring directory and download the Claude Code release signing key into it:

```bash
sudo install -d -m 0755 /etc/apt/keyrings
sudo curl -fsSL https://downloads.claude.ai/keys/claude-code.asc \
  -o /etc/apt/keyrings/claude-code.asc
```

Before trusting the key or registering the repository, run `gpg --show-keys /etc/apt/keyrings/claude-code.asc` and confirm that the only fingerprint shown is `31DDDE24DDFAB679F42D7BD2BAA929FF1A7ECACE`.